A linguistics researcher, Dr. Okafor, has `audio.pcm` from a colleague's Zoom bot. She would like to listen to it and then save it as a WAV file for her analysis tools.

Raw PCM audio from the Zoom Meeting SDK for Linux has no header, so its format has to be given explicitly. The Zoom plugin's Linux guide gives one command to play it and one to convert it:

```bash
ffplay -f s16le -ar 32000 -ac 1 audio.pcm
ffmpeg -f s16le -ar 32000 -ac 1 -i audio.pcm output.wav
```

Both commands share three flags. `-f s16le` declares signed 16-bit little-endian PCM. `-ar 32000` sets the sample rate, matching the 32kHz rate that the guide says Zoom uses. `-ac 1` means mono, and `-ac 2` is the flag for stereo. The second command writes `output.wav`.